**What keeps working when an MCP setting is off in Claude Desktop on 3P**

Turning off a managed-configuration key in Claude Desktop on 3P (third-party deployments) does not always stop everything its name suggests. Three MCP keys have exceptions that administrators should know.

`isLocalDevMcpEnabled` ("Allow local MCP servers") has existed since 1.2581.0 and is `true` by default. It permits local MCP servers, which run over stdio, that users add in Developer settings. At `false`, it also halts most plugins' local servers and their bundles, along with the local servers of users and projects in Code. Still running are hooks, language servers and servers from org-plugins. A check that depended on a stopped server may pass. A `false` delivered through MDM restricts local `managedMcpServers` entries to those in the MDM profile, and without `parentSettingsBehavior: merge`, Claude Code managed settings usually take precedence.

`mcpAppWidgetsEnabled` ("Interactive content", since 4.4212.0) is the switch for answers made of images, charts, quizzes, itineraries and other cards, with image finding available where web search uses Brave. It does not hide MCP Apps, the widgets that connectors provide, which display on the computer at either value. When the key is on, OpenTelemetry records of Claude's responses omit the cards.

`mcpFileDownloadsEnabled` saves files returned by tools of managed `http` servers. In recent versions it asks before each server's first file, then tool policy and permission mode take over. Files embedded in a tool's answer, such as those from Google Drive or Microsoft 365, are saved even when the key is off.